A logistics developer connects Claude Code to an in-house shipping service and notices that Claude never uses one action, the one with a very long descriptive label. The cause is a limit on tool names in MCP (Model Context Protocol), the open standard that gives Claude Code tools from external servers. Claude Code refers to each such tool by a full name of the form `mcp__<server>__<tool>`. The API accepts at most 128 characters, so Claude Code does not send a tool with a longer name to Claude. It reports:

```
Tool "mcp__<server>__<tool>" is not sent to Claude: its name has <N> characters and the API accepts at most 128
```

The message names the affected tool, and `<N>` gives its length. The developer compares that number with 128 to see how far over the limit the name is.